Preparing an internal review, an administrator wants to treat a clean sandbox status in Claude Desktop SSH sessions as evidence that a server matches company policy for both folders and network access.

The status covers less than that. It is Claude Code's own report from the host, and Claude Desktop compares only part of it with the policy.

* **Folders**: the folders that the sandbox allows aren't compared with the folders in the policy.
* **Network hosts**: if the report lists the allowed network hosts and one from the policy is missing, Claude Desktop 3.6556.1 or later reports `overridden`, the status for a sandbox policy that isn't fully applied. Network hosts that the remote host's own settings add aren't checked.

A server could therefore allow extra network hosts or different folders without the status changing.